**Q: Just checking: if I set `BASH_DEFAULT_BACKGROUND_TIMEOUT_MS`, my foreground shell commands in Claude Code keep their existing timeouts, correct?**

Correct. `BASH_DEFAULT_BACKGROUND_TIMEOUT_MS` is an environment variable added in Claude Code 2.1.336, and it leaves foreground timeouts alone. Its job is to lengthen the default time limit of background shell commands, and it does so in Agent SDK sessions and cloud sessions. If a long background shell command in one of those sessions runs into the default limit, this variable gives it more time without changing how long commands in the foreground may run.